Every morning an operations coordinator copies figures from the company's business system into a chat channel by hand. She asks a developer to make a bot do it at nine each day.

Zoom's `zoom-erp-chatbot-sample`, covered in the Zoom plugin's Team Chat samples reference, has a scheduled alerts pattern built on `node-cron`, which runs a function on a cron schedule:

```javascript
const cron = require('node-cron');

// Daily report at 9 AM
cron.schedule('0 9 * * *', async () => {
  const report = await getERPReport();
  
  await sendChatbotMessage(channelJid, accountId, {
    head: { "text": "Daily ERP Report" },
    body: [
      { "type": "fields", "items": report.fields },
      {
        "type": "actions",
        "items": [
          { "text": "View Details", "value": "view_report" }
        ]
      }
    ]
  });
});
```

The expression `'0 9 * * *'` fires daily at 9 AM. The job fetches data with `getERPReport()` and posts a message headed "Daily ERP Report", with a `fields` block of report fields and an `actions` block whose "View Details" button has the value `view_report`.